**Q: I'm starting a .NET project that calls Claude. Is there an official C# library, or am I stuck with community wrappers?**

There is an official one. The C# SDK is Anthropic's own SDK for calling the Claude API from C#, so a community wrapper isn't required. It supports tool use through the Messages API, and it adds a beta helper, `BetaToolRunner`, that runs tool execution loops automatically. If your code is built on Microsoft.Extensions.AI, the SDK integrates with the `IChatClient` interface, including function invocation. It also supports Managed Agents, which is in beta. The client class you start from is `AnthropicClient`, found in the root namespace:

```csharp
using Anthropic;
```